The platform engineer at a logistics company can send messages and manage files for a route-planning tool, but she also has to do work that affects the company's Claude account as a whole. Her current role is `roles/claude.user`.

Her company uses Claude Models on Google Cloud (Anthropic managed), where setup creates an Anthropic organization for the Google Cloud project and that organization holds one or more workspaces. Organization-level routes act on the Anthropic organization as a whole, not on a single workspace. The predefined IAM role that carries the permissions checked on the organization is `roles/claude.admin`, displayed as Claude Admin.

Someone who can change the project's IAM policy grants her `roles/claude.admin` on the project. She loses nothing by switching, because Claude Admin allows everything `roles/claude.user` allows, including sending messages, and adds the organization permissions on top.